The quality band is the first of three adoption gates in an eval-driven Claude cost-reduction search. It requires a candidate change's held-out score to land within a named band of the incumbent, the configuration currently in place. The band has to be stated before the run. A candidate also needs to pass the cost-margin and mechanism gates before it is adopted.